**Q: How do I implement "undo last turn" with the Claude SDK helper for message threads? I don't see a rewind method.**

Build a new helper from a shortened history. With message threads, the Claude API beta that stores a conversation server-side, the helper exposes its fields and full conversation as params: `thread.params` (C#, Go: `thread.Params`; Java: `thread.params()`; PHP: `$thread->params()`). The steps are:

1. Read the params.
2. Cut `messages` back so that the unwanted turns are gone.
3. Pass the params to the method that creates a helper, which starts a new thread.

Forking won't undo anything, since a fork always takes the whole conversation. Outside Ruby, the params omit request options, so supply those again.